**I've been pasting `created_at` straight into the OCSF `time` field for my Compliance API Security posture events. A colleague says that's wrong. How should the timestamps be filled in?**

Your colleague is right. In the mapping to the Open Cybersecurity Schema Framework (OCSF) 1.6.0, `time` is a number: convert the RFC 3339 `created_at` string to milliseconds since the Unix epoch, then truncate to a whole number. The untouched string goes in `metadata.original_time`. A third timestamp, `metadata.logged_time`, records when you stored the activity (your `stored_at` value), also in epoch milliseconds.

```json
{
  "time": 1794495872517,
  "metadata": {
    "original_time": "2026-11-12T15:04:32.517208Z",
    "logged_time": 1794495910000
  }
}
```

In this sample excerpt, the fractional seconds `.517208` are cut to `517` milliseconds in `time`, while `metadata.original_time` retains every digit.